**Decision guide: reading the result of a merge**

After two subagents are merged under step 2 of Anthropic's single-agent-loop-kit, the eval is run and compared with the last kept variant. Claude then recommends a course of action, and the person makes the call.

| Result | What Claude recommends | What follows |
|---|---|---|
| Holds | Keep it | Once kept, the old pair's code and prompts are deleted, and the merged agent gets a row in the inventory and its own verdict |
| Unclear | More reps (repeat runs) | See "When a result is unclear" in `SKILL.md` |
| Worse | A fix, after reading traces | If the person agrees, the fix is made and rerun as the next variant |
| Still worse after a fix | Revert | What was learned is noted in `PLAN.md` |

"Unclear" has a narrow meaning: worse by a single rep on a task the merge should not touch, with no cause in the trace.

For a worse result, the order matters. Claude reads the traces of the tasks that got worse before changing anything. The kit names two usual causes: a rule lost in the merged prompt, or a tool description that no longer says when to use it. A fix is a change like any other, with its own variant and its own comparison.

The measurement behind the recommendation also covers the neighbours' tasks, because the merged agent holds both tool sets. Tasks that formerly needed only one of the pair are checked for slowdowns and unneeded calls, and agents that ran before or after the pair are checked for whether they still receive what they used to. "Paths that changed" in the `compare.py` comparison lists tasks whose route moved.